# Code review: a tool dispatcher and prompt for a Claude Sonnet 5.5 coding agent

The pull request contains a Python dispatcher for the agent's harness, the program that executes the model's tool calls, and one system prompt line.

```python
def find_tool(name, tools):
    if name not in tools:
        raise SystemExit("unknown tool")
    return tools[name]
```

```text
Run a quick syntax check, then report the change as done.
```

**Dispatcher.** Exiting on an unknown name is too strict. Claude Sonnet 5.5 occasionally calls a declared tool with different letter case, such as `bash` for `Bash`, and can pass a known parameter under a slightly altered name. Neither should be fatal. A tolerant lookup accepts an unambiguous match:

```python
def find_tool(name, tools):
    if name in tools:
        return tools[name]
    matches = [n for n in tools if n.lower() == name.lower()]
    return tools[matches[0]] if len(matches) == 1 else None
```

When this returns `None`, the harness can answer with a `tool_result` that has `is_error: true` and spells out the exact expected name. Claude Sonnet 5.5 usually sends a corrected call on the next turn. The same error route suits a misnamed parameter.

**Prompt.** The line accepts a check that the recommended verification prompt for Claude Sonnet 5.5 rejects. Under that prompt, checking syntax alone doesn't qualify, and neither does a check command that never started. If the only obstacle is the project's declared dependencies, the model is told to install them, unless instructed otherwise, using the project's own package manager and lockfile, as with `npm install` or `pip install -r requirements.txt`. Sudo and the system package manager are off limits. Only where no real check can run at all should the model name the check it didn't run and explain why, in place of reporting the change as done. Please rewrite the line along those terms.